**"Manage SSO" versus "Setup SSO": verifying a deleted connection**

The "Setup SSO" button on the "Identity and access" page shows that a Claude or Claude Console organization's single sign-on (SSO) connection has been deleted. After removing the connection during an identity provider switch, refresh that page and confirm that the button state has changed from "Manage SSO" to "Setup SSO". This check comes directly before setting up the new identity provider.